`/release-context` is a slash command included in the FXMacroData plugin, a Claude marketplace plugin that offers official economic data, release calendars and actual release times. The command reviews scheduled macro releases. It also reviews recent changes of two kinds, publication changes and revision changes. It belongs to a set of six slash commands in the plugin.